When a turn in Claude Code is cut short, the cause may be a person, a different session or the system itself. A hook can learn both that the interruption happened and which of those three was responsible. The hook event that fires at that moment and carries this information is named `Interrupt`, and it first appeared in release 2.1.335.